**Q: What can my C# code subscribe to and call on the C++/CLI wrapper around the Zoom Video SDK?**

`ZoomSDKManager`, the C++/CLI wrapper in the Zoom plugin's WinForms example (anthropics/knowledge-work-plugins), exposes three managed events and three methods. `SessionStatusChanged` carries `SessionStatusEventArgs`. The two video events, `PreviewVideoReceived` and `RemoteVideoReceived`, both carry `VideoFrameEventArgs`. The methods `Initialize()`, `JoinSession(...)` and `StartVideo()` each return `bool`, and `JoinSession` takes four managed strings named `name`, `token`, `user` and `pw`.

```cpp
event EventHandler<SessionStatusEventArgs^>^ SessionStatusChanged;
event EventHandler<VideoFrameEventArgs^>^ PreviewVideoReceived;
event EventHandler<VideoFrameEventArgs^>^ RemoteVideoReceived;

bool Initialize();
bool JoinSession(String^ name, String^ token, String^ user, String^ pw);
bool StartVideo();
```